**We only want Claude to run code for data analysis, no web access. What does the code execution tool cost?**

When a Claude API request includes neither `web_search_20260209` (or later) nor `web_fetch_20260209` (or later), code execution is billed by execution time. That time is tracked separately from token usage, under these terms:

* Execution time has a 5-minute minimum.
* Each organization receives 1,550 free hours per month.
* Usage beyond 1,550 hours costs $0.05 USD per hour, per container.

As an example, an organization that accumulates 1,650 container hours in a month is 100 hours over the allowance and pays $5 USD for execution time. The allowance belongs to the organization, and token charges are additional.